`temperature`, `top_p`, and `top_k` are sampling parameters in a Claude Messages API request. On Claude Opus 5.6, including any of them can produce a 400 error, and setting one to its default value does not make it safe to send. This is a breaking change for code that moves from Claude Opus 4.6, Claude Opus 4.5, or Claude Opus 4.1. Such code should leave all three out of the request and steer the model's behavior with the prompt.